Anneke, an Admin of a research lab's Claude Console organization, placed every scientist into a directory group, matched the groups to roles, and saved. Afterward she found that she had become an ordinary User. She had never added herself to the group intended for administrators.

This is a known outcome of enabling group mappings, the setting that assigns roles from Identity Provider (IdP) group membership under just-in-time (JIT) or SCIM provisioning in Claude or Claude Console. If the person configuring the mappings isn't assigned to an IdP group mapped to an Admin or Owner role, their permissions are downgraded to User. Prevention happens before clicking "Save changes": the person doing the setup joins a group that will be mapped to Admin (Console) or Owner (Claude). Anneke can recover by having another Admin restore her role, or by assigning herself to the Admin-mapped group in the IdP.